A backend engineer notices that Claude Code picked up a skill from a connected server without prompting him, and did so again after the server revised that skill. He never changed any mode settings and would like to be asked first.

This is how Skills over MCP behaves in that mode. The beta feature lets an MCP server deliver its own skills alongside its tools. In Claude Code's auto mode, which is the default, and in bypass mode, a skill can load without asking, even after it changes. The exception is when an ask rule or the connector's Ask setting applies. Since he is still in the default auto mode, an ask rule or the connector's Ask setting is what would bring a prompt before the skill loads.